If a field must be present and only one value is legal, an enum offers nothing to choose from. The Claude API SDKs for C#, Go, Java, PHP, and Ruby drop the single-member enum that used to type each such field once they target API version `2026-10-21`, and the field is a constant instead. Requests and responses keep the same JSON, so the work is in source code that mentions the removed types. This migration item is known as "one-value enums are constants."